**I assumed an agent built on a language model only takes text, so I've been converting my binary files first. Is that required for Managed Agents?**

That assumption doesn't hold for Claude Managed Agents, which is in beta. Binary files can be mounted in a session's sandbox, and the agent can process them there with appropriate tools. Converting to text is therefore not a condition for mounting, because the agent can work with any file type.

A binary is mounted like any other file, through an entry with `"type": "file"` and its `file_id` in the session's `resources` array. Give the upload a descriptive name so the agent can identify it. The mounted binary is a read-only copy, so any altered version gets written to a new path in the sandbox.